# Pairing Session: Running the Worker Under a Service Account on macOS

Dana and Ravi are preparing a Mac for a self-hosted Claude Managed Agents worker (beta) that mounts memory stores under `/mnt/memory`. The worker runs as a user named `agentworker`.

**Ravi:** Why can't I just `mkdir` the path?

**Dana:** The macOS root volume is read-only, so `/mnt` can't be made that way. We put the real directory on the writable data volume and let macOS present `/mnt` as a symbolic link to it. All of this needs administrator rights. The usual command says `"$USER"`, which means your own login, so we substitute the worker's account.

```bash
sudo mkdir -p /System/Volumes/Data/mnt/memory && sudo chown agentworker /System/Volumes/Data/mnt/memory
```

**Ravi:** Could it live somewhere else?

**Dana:** It could, provided the path in `/etc/synthetic.conf` matches. Anthropic has tested `/System/Volumes/Data/mnt` alone, so we'll keep it. I ran `cat -et /etc/synthetic.conf` and the file doesn't exist, so step two is safe.

```bash
printf 'mnt\tSystem/Volumes/Data/mnt\n' | sudo tee -a /etc/synthetic.conf
```

**Ravi:** It echoed the line. Should I repeat it to be sure?

**Dana:** No, each run appends a duplicate. That command created the file and mapped `mnt` to the directory containing `memory`. The `\t` supplies the tab that must divide the columns.

**Ravi:** Do we reboot now?

**Dana:** There's no need. Step three builds the link, and step four verifies it.

```bash
sudo /System/Library/Filesystems/apfs.fs/Contents/Resources/apfs.util -t
ls -ld /mnt /mnt/memory
```

**Ravi:** The first line ends in `/mnt -> System/Volumes/Data/mnt`, and `agentworker` owns `/mnt/memory`.

**Dana:** Then start the worker. Anthropic tested this sequence on macOS 26.7.1 with the `ant` CLI worker.